**Why rapid re-checks get status 429**

While adjusting firewall rules for his agency's trace receiver, Deepak wrote a shell loop that asks Anthropic to try a delivery every two seconds. Some calls return an ordinary JSON answer, and others come back with status 429.

The loop calls the Claude API endpoint `POST /v1/organizations/telemetry_destinations/{destination_id}/test`, which sends one test span to a telemetry destination. Tests of one destination should be spaced 10 seconds apart, and a request that comes sooner may be answered with status 429.

The fix is to wait 10 seconds between calls for the same destination ID. Deepak should also keep two signals apart. The destination's answer to a test span comes in a 200 response, where `result.type` is `success` or `failure`. A 429 may be the API's reply to a test requested too soon.